A cleanup script at a game studio deleted all of `data/` from the Docker Compose install of its Claude Enterprise MCP tunnel. The developer who maintains the bug-triage tools finds no current backup.

The directory can be rebuilt. From the deployment directory, he first creates it with the required mode and owner:

```bash
sudo install -d -m 0700 -o 65532 -g 65532 data
```

Next he stores the tunnel's connect token again but doesn't start the stack. He then puts the certificates back in the way that fits his host and certificate option. After setup passes, or after the certificate copy, he creates both containers again. He skips that step if the procedure for switching to a certificate authority (CA) that setup added has already done it.

One task remains if the connect token he stored is new: an Owner (Owner or Primary Owner) revokes the old token.